Upgrades and syncs of a Claude Enterprise MCP tunnel on Kubernetes keep working after the `tunnel-setup` Secret, which stored the setup token, has been deleted. An engineer tidying up after setup might be tempted to strip the related chart value too. That value should be left alone: the install's `certificates.setupTokenSecret` setting remains in place while the Secret is removed. Removing the Secret also doesn't revoke the token, which an Owner does on the tunnel's page in claude.ai.